**`allowed_roots` and `read_only_roots` for memory stores**

`allowed_roots` and `read_only_roots` are lists of directories for the file tools in a self-hosted Claude Managed Agents sandbox. `EnvironmentWorker`, the SDK worker (Python, TypeScript or Go) that executes tools on your infrastructure, fills them in for attached memory stores. Every store directory is added to `allowed_roots`, and any store attached with `access: "read_only"` is added to `read_only_roots`. The agent then handles its memories with the ordinary `read`, `write`, `edit`, `glob` and `grep` tools.